**My upload to the Claude Enterprise Plugins API came back 409 with `plugin_name_taken`. Can I just push my files as a new version to the ID in the error?**

Check first. The code means the marketplace already has a plugin with that name, and `error.details.plugin_id` points to it, but a colleague might have created it. Fetch it and look at `created_by`, which is `null` if no creator was recorded:

```
GET /v1/organizations/plugins/{plugin_id}
```

If it turns out to be the plugin you intended to update, upload your files to it as a version with `POST /v1/organizations/plugins/{plugin_id}/versions`. If it belongs to a different effort, pick another name for your upload. Choose another name as well when the error carries no `plugin_id` at all.